Back from a medical staffing conference, a recruiter sorts through partial notes on people she met. For one physician she has only an NPI number, an identifier copied from a form. For another contact she has a name and the hospital where he works, and for a third just a phone number. She wants a way to follow up with each.

The RocketReach plugin for Claude Code and Cowork includes `enrich-person` for this purpose. It looks up a person's profile from any of six starting points: name, email, phone, LinkedIn URL, NPI number, or name plus employer. Her three cases match the NPI number, the name with employer, and the phone options. The plugin's Claude marketplace listing says the lookup returns the person's profile along with verified contact info, specifically emails and phones.